**Rebuilding the order of attempts behind one Claude response**

One response from the Claude API can stand for several attempts when the server-side fallback beta is on, since a refusal sends the request to another model. Say a call to Claude Opus 5.6 passed through two fallback models. To learn which models ran and in what order, go through `usage.iterations`. To learn which refusal category applied each time a model declined, go through the `fallback` blocks of the same response. Together those two parts reconstruct the request's path.